**Q: I'm new to the Claude API. People keep saying "limits", but sometimes they seem to mean money and sometimes traffic. Which is it?**

Both, because the Claude API has two separate types of limits. Spend limits are about money: they set the maximum monthly cost that an organization can incur for API usage. Rate limits are about traffic: they set the maximum number of API requests that an organization can make over a defined period of time.

When a request is blocked, work out which kind you hit. A rate limit concerns how fast you are sending work, and that capacity keeps replenishing. A tier's monthly spend cap concerns your total cost, and reaching it pauses usage until the next month begins or a higher limit is granted.